**Q: I assumed the compliance chat list would show the newest chats first, but my first page is full of old ones. Is this a bug?**

That is the expected behavior. The Claude API's List chats endpoint, `GET /v1/compliance/apps/chats`, sorts chronologically with time ascending, so the earliest timestamps come first. The timestamp it uses depends on the `order_by` query parameter: `created_at` by default, or `updated_at` for org-wide queries, meaning those without `user_ids[]`. When two chats share the same value for that key, the tie is broken by chat id. To skip older chats under the default sort, add a `created_at.gte` filter with an RFC 3339 time.